**My team uses Claude, but I can't get into Claude Science. Who do I ask, and is there anything I can do while I wait?**

Start at claude.ai/science. If you see **Request access** there, select it to ask your admin. When Claude Science (beta) is available for your organization but hasn't been set up, an admin turns it on from the admin settings page at claude.ai/admin-settings/claude-science.

Your organization may instead still be waiting for access, since Claude Science isn't available to some Team and Enterprise organizations yet. In that case you may be able to add your work from the standalone Claude Science app to Claude in the meantime, at claude.ai/move-claude-science, provided your admin allows it.